In a university makerspace, the booking system for laser cutters and 3D printers has a small tool server that answers only on the lab's internal network. A student developer wants a Claude assistant to check machine availability through it, and the lab gets Claude through its AWS account.

The tool server is an MCP server, a server that offers tools for Claude to use. On Claude Platform on AWS, where Anthropic operates the Claude API and AWS handles access and billing, only MCP servers exposed over the public internet are supported. MCP tunnels are not currently available on this platform, so the student can't rely on one to reach the lab network.

As long as the booking server is reachable only internally, it falls outside what the platform supports. To use it there, the lab has to expose that MCP server over the public internet.